**Worked example: matching requests to Keenable's skills**

Suppose an analyst wants Claude to do web research and finds Keenable among the plugins in the Claude marketplace. According to its listing, the plugin supplies web search and clean page extraction through an MCP (Model Context Protocol) server that Keenable hosts, together with skills for everyday web research and for cited multi-source research. The listing also says that the plugin is keyless, meaning that it needs neither a signup nor an API key.

The analyst has four requests, and each one can be matched to a skill by the uses that the listing gives.

1. *Read the page at a URL the analyst already has.* The content of a known URL is a stated use of `keenable-web`, the skill that searches and reads the web with Keenable.
2. *Find a product's release notes and its price.* Release notes and prices both belong to `keenable-web`, as do current information, documentation, news, and sources for a claim.
3. *Analyze the competitors in a market.* Market and competitor analyses are listed under `keenable-deep-research`, which runs multi-source web research with Keenable and synthesizes a cited answer.
4. *Compare several products in more detail than one search can cover.* Detailed comparisons of that kind also fall to `keenable-deep-research`, whose other listed uses are literature reviews and due diligence.

The first two requests fit `keenable-web`, and the last two fit `keenable-deep-research`.